A travel-planning assistant tidies each Claude reply before saving it to the conversation history, trimming text in every content block. When that history is sent back, some calls fail with a 400 whose message opens with something like `messages.1.content.0`.

That prefix is the position of the offending block in the request. The cause is a thinking block, a content block of type `thinking` or `redacted_thinking`, that no longer matches what the Claude API returned. A mismatch can produce a 400 `invalid_request_error` containing this text:

```text
`thinking` or `redacted_thinking` blocks in the latest assistant message cannot be modified. These blocks must remain as they were in the original response.
```

The developer can use the position to find the block, then compare it with the original response. The remedy is to exclude both block types from the tidying step so that they are resent unchanged.